For a board slide, Leila, a university department administrator, wants Claude usage by team instead of by person. After building the table, she notices the teams add up to more than the organization's total.

The per-team view comes from List User Activity (`GET /v1/organizations/analytics/users`, Claude API beta organization analytics, Claude Enterprise plan, `read:analytics` key). Its rows are per member by default, and the one grouping it supports aggregates them per RBAC group; any other dimension returns 400.

```http
GET /v1/organizations/analytics/users?date=2026-03-16&group_by[]=rbac_group_id
```

The overshoot is expected. A user is attributed to every group they held at any point during each covered UTC day, so someone in two groups is counted in both. Grouped rows are therefore not an exclusive partition and can sum above org-level totals, which makes them unsuitable for a pie chart of shares.